Every delivery slip at a laundry service for hotels gets keyed into an aging desktop program, and a developer has automated the job with an agent on Claude Sonnet 5. It works, but the service earns very little per slip, and the images sent at each step make up a bill the owner wants smaller.

The agent relies on computer use, the Claude Platform capability for operating a computer, and the resolution of the images it receives affects cost. For particularly cost-sensitive workloads, two lower-cost choices still perform strongly on Claude Sonnet 5: 720p and 1366×768. Both are smaller than 1080p, the size that Anthropic's internal testing found to balance performance and cost well.

The developer can resize captures to 1366×768 or 720p before sending them, replay a batch of slips, and keep the cheaper size if the entries still come out right.